**EFS prerequisites, sorted by side**

Enterprise Frontier Safeguards (EFS) on Claude Platform sets conditions on both parties before a customer-held bucket is connected.

- **Customer:** you have onboarded them, and Anthropic has approved their user profile.
- **Person doing the work:** they hold the Organization Admin role.
- **Organization:** you have checked its access to EFS. If you register a customer's key, you have also checked its access to customer-managed keys.

The check for customer-managed keys is the one item that is conditional.